**Worked example: finding the minimum `ant` version for a research agent**

A developer is building a research agent on Managed Agents and drives it with the Anthropic CLI (`ant`). She writes down six requirements and looks up the release that added each one.

| Requirement | Added in | Date |
|---|---|---|
| Session budgets and skills auto-loading from GitHub | 1.22.0 | 2026-08-06 |
| `output_behavior` on dream creation | 1.23.0 | 2026-08-13 |
| Mounting a public GitHub repository in a session without an `authorization_token` | 1.32.0 | 2026-09-10 |
| The web fetch error code `content_too_large` | 1.32.0 | 2026-09-10 |
| `url_sources` on the web fetch tool | 1.33.0 | 2026-09-15 |
| The model `claude-sonnet-5-5` | 1.36.0 | 2026-09-28 |

The second row concerns memory. A dream takes a memory store as input, and `output_behavior` selects whether it creates a new memory store or updates the input store in place.

The highest entry is 1.36.0, so that is her minimum. The releases she passes on the way include features she did not list. Version 1.22.0 also added the advisor tool and pinned inference location, and 1.32.0 added auto mode tool permissions for Managed Agents.

Next she tests how the model choice moves the answer. `claude-opus-5` was added in 1.21.0 (2026-07-24), so with that model `url_sources` becomes the deciding item and the minimum drops to 1.33.0. Choosing `claude-opus-5-5` sets it at 1.35.0 (2026-09-22). Choosing `claude-haiku-5-5` raises it to 1.39.0 (2026-10-07), the release that also gave `/v1/models` its lifecycle stage fields and filter.